**My prompt cache hits on Claude Haiku 4.5 look fine during a tool loop, then fall off whenever the human types a follow-up. I haven't touched the thinking settings or edited the history. What's going on?**

You're seeing the effect of thinking being stripped. Claude Haiku 4.5 by default keeps thinking blocks (Claude's reasoning) only for the turn in progress. The human's follow-up is a user message that isn't a tool result, so every earlier thinking block gets removed. The messages no longer match what was cached, and the prompt cache misses from the first removed block onward. The cache for your tools and system prompt is kept. With interleaved thinking, which puts blocks between tool calls, a strip can invalidate more of the cache.